# Outbound and Inbound Correspondence Compared in the Litigation Counsel Plugin

The `litigation-legal` plugin in Anthropic's claude-for-legal repository treats letters that a company sends differently from papers that it receives. Each direction has two skills and its own folder.

| | Outbound | Inbound |
|---|---|---|
| Skills | demand-intake, demand-draft | demand-received, subpoena-triage |
| Folder | `demand-letters/[slug]/` | `inbound/[slug]/` |
| Holds | Outbound demands | Incoming demands, subpoenas, regulator letters |
| Files | `intake.md`, `draft-v1.docx`, `checklist.md` | `incoming.[ext]`, `triage.md`, and `response-v1.docx` if there is a response |

On the outbound side, demand-intake comes first and adaptively collects context: the parties, the facts, leverage and privilege filters. The demand-draft skill then runs an FRE 408 / privilege gate, a check that precedes drafting. It goes on to produce a `.docx` with `[CITE:___]` placeholders where legal authority belongs, writes a post-send checklist and offers to create a matter.

On the inbound side, the skill depends on what arrived. For a demand, demand-received triages merit and options and cross-checks the portfolio. For a subpoena, subpoena-triage classifies it, analyzes scope, burden and privilege, and produces an objections framework and a compliance plan.

Neither folder lives inside `matters/`, because each folder has a distinct workflow: matters are tracked in the portfolio, while a demand letter or inbound item may or may not rise to one. A further folder, `oc-status/[YYYY-MM-DD]/`, is kept apart because weekly outside-counsel status drafts are periodic artifacts; it contains `_summary.md` and one email per matter. Where things relate, the `related_matters` field and cross-links in `matter.md` tie them together.

Every output in either direction is a draft for attorney review, not a legal conclusion.